**Q: Doesn't Claude Tag start from zero in every thread? I assumed nothing carries over.**

Some things do carry over. Claude Tag has a memory made up of notes, called memory notes, that Claude can use in later threads. Claude writes one on its own when it learns something that should still apply after the current thread ends. Typical examples are a preference, a convention, who owns what, or a correction. People can manage the notes as well: anyone in the channel can ask Claude to add a note, correct one, or remove one, simply by talking to it there. Memory is advisory, so the channel instructions, which are the rules a person writes for the channel, take precedence over a note.